**Is there any way for me, as a regular employee, to look at my HR info from isolved while I'm chatting with Claude?**

Yes. The isolved People Cloud connector, which is listed in the Claude marketplace, is built for that purpose. A connector links Claude to an outside service, and this one gives employees self-service access to their own isolved HR data from inside Claude. Self-service here means that you look up and act on your own records yourself, such as time off and pay information. The listing sums it up as "Your isolved data, inside Claude." What you can actually do depends on how your organization has configured isolved and which services it has enabled.